A developer at a marketing agency builds a page showing who worked in a given client project each day. Some project IDs make the request fail with a 400 error, and for others a few busy people show nothing in `chat_metrics`.

Both symptoms follow from how the Claude Enterprise Analytics API filters user activity by project. The filter accepts only IDs of classic projects, the kind that bundle chats. IDs beginning with `chan_` belong to the new projects experience and return a 400 error, so the page must skip them.

Each day's project activity is also counted in a single place. If the user sent a chat message that day in Chat and Cowork unified, which brings Cowork's features into claude.ai chat, all their project activity goes to `chat_cowork_unified_metrics.chat`. On other days it goes to `chat_metrics`. The page needs to read both locations.